**Do different editors mean different products?**

An engineering manager named Dana is listing tools for a mixed team. Some people live in the terminal, others use VS Code or a JetBrains IDE, and the designer prefers an app. She worries that each person would get a different assistant underneath, and she is unsure where Slack belongs on her list.

Claude Code calls each place you access it a surface. The surfaces are the CLI, VS Code, JetBrains, Desktop, and claude.ai, and all of them share the same engine. Dana's teammates can therefore pick whichever one suits their habits.

Slack and the Chrome extension go in a separate column. They are integrations that connect to a surface rather than surfaces themselves. A shared engine does not mean shared local files, though: cloud sessions don't read `~/.claude/` on a person's machine.